`confluent-cloud-flink-sql`, one of the skills in the Streaming Skills Plugin from the Claude plugin marketplace, writes and debugs Flink SQL that runs on Confluent Cloud. It enforces the dialect boundary between Confluent Cloud and open-source (OSS) Apache Flink. Among its listed use cases is the situation where the working directory is a Confluent Cloud Flink workspace.